A podcast-notes tool sends episode transcripts to Claude for summaries. Episodes range from ten minutes to three hours, and the developer guesses each request's size by dividing the character count by a number he picked himself. His cost estimates drift, and long episodes use up more of his rate limits than he planned.

The Token Counting API in the Claude API replaces the guess. It counts the tokens in a message, the units in which the message's size is measured, before that message is sent, which helps with managing both costs and rate limits.

His code calls `POST /v1/messages/count_tokens` at `https://api.anthropic.com` for the message first. With the count in hand, the tool can decide whether to send the transcript to `POST /v1/messages` now, hold it for later, or split it.